Four text blocks make up a sample `claude-opus-5-6` answer built from two `search_result` blocks in the Claude Messages API. The first introduces the answer and ends with "**What it does:**", the second describes the product and credits "Product Overview", the third is the label "**Available plans:**", and the fourth lists the plans and credits "Pricing Plans". The two lead-in blocks carry no attribution. The other two each report their result's `source` and `title` in a separate `citations` array.